A stale sign-in, or a proxy or bot-protection service answering instead of the transcription service, is the usual reason Claude Code voice dictation gets refused with an HTTP status in the 400 range. Claude Code never retries those statuses, whereas it retries any other status once if you're still recording when the refusal comes. Run `/login` first, then check for a VPN or proxy should the same status return. Because a server actually responded, this is not an outage. The error text is `Voice stream error: WebSocket upgrade rejected with HTTP <status>`.